**Letting old Claude sessions in Slack expire**

Marisol runs operations at a freight company where people have asked Claude questions in Slack for two years. She wants Anthropic's records of long-finished conversations to clear out by themselves, though she hopes to spare the dispatch channel.

The feature for this is **Retention period for Claude Tag sessions**, available on the Enterprise plan. Claude Tag is Claude working in Slack, and a session is its work in one thread, channel, or direct message. The organization picks a period from 30 to 36,500 days, and sessions with no activity for that long can be deleted, including sessions already past the period.

Marisol can't spare the dispatch channel, because no channel or person can be exempted. Deleted sessions can't be recovered, and people aren't notified, so she warns the team herself before saving a number.